**Question: After cancelling my Claude batch from TypeScript, the status reads "canceling" instead of "canceled". Did the call fail?**

The call worked. In the TypeScript SDK, you cancel a batch in the Message Batches API by passing its `id` to `client.messages.batches.cancel`, and the batch object that comes back has a `processing_status` of `"canceling"`:

```typescript
const cancelled = await client.messages.batches.cancel(messageBatch.id);
console.log(cancelled.processing_status); // "canceling"
```

The word `"canceled"` shows up in a different place. It is one of the values of `result.result.type` on an individual request's result, where it marks a request that was canceled. When you compare these strings in code, note that both are spelled with a single "l".